**Auto mode's outside-read prompt and non-interactive memory use**

Auto mode in Claude Code shows a prompt before the first read outside the working directories. In version 2.1.310 that prompt was improved to say when blocking those reads makes shell commands ask for permission. The same release improved the memory use of non-interactive sessions (`-p`, Agent SDK) during compaction when the transcript file is very large.